**Schema classes in the Claude Java SDK: two allowed declarations**

A schema class, the Java class that defines the JSON shape for Claude structured outputs, must be declared either at the top level or as a `static` nested class:

```java
static class BookList {
    public List<String> books;
}
```

The rule comes from deserialization. To turn a JSON response into an instance of the class, the Claude Java SDK uses the Jackson Databind library (`com.fasterxml.jackson.databind`), and Jackson can't instantiate non-static inner classes.